Greta, a network administrator at an engineering firm, put a second barrier in front of her Claude Code runner VMs: a firewall that sits outside the machine. She wants proof that it blocks traffic by itself, without help from the rule inside the VM.

Setup for Claude Code's self-hosted Agent Proxy (public beta) reuses the egress check script, `egress-check.sh`, for this. Greta turns the firewall's outbound rules on for a throwaway VM built from the runner image, then runs the script there as root. The runner egress rule lets root through, so it isn't what does the blocking.

These lines should end in `is blocked`:

- `outside IPv4`
- `outside IPv6`
- `ping to 1.1.1.1`
- `internal upstream`

The `Anthropic API` line should end in `is blocked` too, unless direct API access is open.